**Reaching beyond the open email**

Lena, a project manager, asks Claude in Outlook to find last month's thread about a venue and check when three teammates are free. It works only from the message on her screen, so she has been opening old emails one by one.

The deciding factor is Microsoft Graph consent. Without it, the Claude for Outlook add-in's own tools read the email or event the user has open. With it, those tools can read mail and calendar entries from anywhere in the user's own mailbox and calendar, and look up other people's free and busy times. Lena's two requests need that consent.

The wider reach matters to administrators too: where the organization routes Claude for M365 telemetry to a custom OpenTelemetry collector, tool outputs can include the mail, calendar entries, and free and busy times that Claude reads.